**Design note: the three parts of a Claude sublease summarizer**

A legal summarizer on the Claude API divides into extraction, instruction and request.

*Extraction.* A PDF library supplies the document text. Anthropic's examples pair Python with `pypdf`, Ruby with `pdf-reader`, Rust with `pdf-extract`, PHP with `smalot/pdfparser`, Java with `org.apache.pdfbox:pdfbox`, Go with `github.com/ledongthuc/pdf`, C# with `PdfPig`, and TypeScript with `pdf-parse`.

*Instruction.* The prompt is built for consistent structure. It first lists the details to extract. It then requests bullet points nested under an XML header per section, illustrated with `<parties involved>`. It tells Claude to write "Not specified" for information that the document does not explicitly state, and to skip any preamble. The document text closes the prompt.

*Request.* In the Anthropic Python SDK, a function with the signature `summarize_document(text, details_to_extract, model="claude-opus-5-6", max_tokens=16000)` assembles that prompt into a variable named `prompt` and sends it:

```python
response = client.messages.create(
    model=model,
    max_tokens=max_tokens,
    system="You are a legal analyst specializing in real estate law, known for highly accurate and detailed summaries of sublease agreements.",
    messages=[
        {"role": "user", "content": prompt},
    ],
)

return next(block.text for block in response.content if block.type == "text")
```

Here `client` is `anthropic.Anthropic()`, and the default model is Claude Opus 5.6. The role, a legal analyst who specializes in real estate law, goes in the `system` parameter. The instructions and the agreement travel together in one user message. The return statement filters `response.content` by block type and hands back the text of the first block whose type is `"text"`.